`event_start` and `event_delta` are live-preview events on the SSE (server-sent events) stream of a session in the Claude Managed Agents beta. They appear only when the client opts in on StreamEvents with the optional `event_deltas[]` parameter, whose values are `agent.message` and `agent.thinking`.

```
GET /v1/sessions/{session_id}/events/stream?event_deltas[]=agent.message
```

Using `event_deltas[]=agent.thinking` opts in to previews of thinking in the same way. A stream opened without the parameter still delivers session events, but contains no live previews.